C# code written against an Anthropic C# SDK release older than December 2025 may need changes because properties moved to readonly types. That move was flagged as breaking twice, first on 2025-12-01 in version 11.0.0 and again on 2025-12-10 in version 12.0.0. Deserialization inside `HttpResponse` became asynchronous for better performance, and this improvement was likewise reported under both 11.0.0 and 12.0.0.